A contract project has ended, and Tomasz, who runs operations for a design agency, wants to mark the Claude API key that the project used as no longer in service. He guessed at words such as "disabled" and "off" and wants to know which values the API actually accepts.

The Update API Key endpoint of the Claude API, `POST /v1/organizations/api_keys/{api_key_id}`, has a `status` body parameter that sets the status of the key. It is optional and accepts `"active"`, `"archived"`, `"inactive"` or null. Neither of his guesses is on that list. For the finished project's key, he sends one of the listed values:

```bash
curl https://api.anthropic.com/v1/organizations/api_keys/$API_KEY_ID \
    -H 'Content-Type: application/json' \
    -H 'anthropic-version: 2026-10-21' \
    -H "Authorization: Bearer $ANTHROPIC_API_KEY" \
    -d '{"status": "archived"}'
```

A request that only renames the key can omit `status`.